**Q: Streaming Text Completions call, `anthropic` Python SDK 1.x upgrade. What's the target method, and where do I read the text?**

Port it to `client.messages.stream(...)` and read the text from the stream's `text_stream`. Version 1.x removes `client.completions.create()` entirely, so a call with `stream=True` has to move to the Messages API like any other Text Completions call.

The request arguments change in the same way as for non-streaming calls. The `HUMAN_PROMPT`/`AI_PROMPT` string becomes a `messages` list such as `[{"role": "user", "content": "..."}]`, `max_tokens_to_sample=` becomes `max_tokens=`, and `stop_sequences=` carries over. Check the model as well, because retired models such as `claude-2.x` and `claude-instant-*` return a 404 on any SDK version.